# Troubleshooting: the advisor tool is enabled, but the agent still misses hard cases

**Applies to:** the Claude API advisor tool (beta), in which a cheaper driver model can consult a more capable advisor model.

**Symptom.** Adding an advisor leaves the pass rate flat, or raises it only partway while cost per task jumps.

**Check the setup first.** In Python, the tool definition names the advisor in its `model` field, joins the driver's tool list, and needs the beta value. Here `OPUS` holds the advisor's model name and `TOOLS` is the driver's existing list.

```python
advisor = {"type": "advisor_20260301", "name": "advisor", "model": OPUS}
tools = TOOLS + [advisor]
betas = ["advisor-tool-2026-03-01"]
```

With this configuration the advisor is only available. Whether it gets called is up to the driver.

**Likely cause.** The driver is settling borderline cases by itself. The Claude Cookbook cost optimization guide (August 9, 2026) saw this on a ten-claim insurance eval. Claims that the driver took to the Opus advisor came back correct, and the misses were borderline escalation cases on which it never asked. A Sonnet driver at low effort scored 8/10 in both trials, no improvement over running alone. A Haiku driver improved from 7/10 and 4/10 to 9/10 and 7/10, but its cost went from about $0.02 per task to about $0.10 to $0.13.

**Diagnosis.** Compare the failed items with the items the driver consulted on. Failures that cluster among unconsulted items point to this cause.

**Fix.** Gate the consult on a cheap signal, such as a payout threshold or a fraud score band. Recognizing a hard case requires the judgment that the driver is missing, so the pattern works best when an external signal makes that call.